**Fast mode in Claude Tag**

Fast mode is an option in Claude Tag, Anthropic's Claude in Slack, that gives a thread faster output in exchange for a higher cost per token. It is not controlled separately for Slack: Claude in Slack and Claude Code share a single fast mode setting, so an organization that turns it on allows fast mode in both products at once. On the Team and Enterprise plans the setting is off by default.